Sofia handles creator relationships for a skincare company. She pays a dozen video makers and posts on several social networks, and next quarter's budget is due. Her open questions are which of this work helps people find the brand through AI tools, where new money should go, and how to keep the relationships organized.

AirOps says its AI Marketing Platform covers this under "Amplify influential voices and channels." According to AirOps, users can track where creator and social content is most impactful for AI discovery, discover new areas for investment, and manage partnerships. Those three activities line up with Sofia's questions: tracking for the current impact, discovery for the next investment, and partnership management for her creators. The AirOps AI Marketing Platform is powered by Claude and is listed in the Claude Marketplace.